Sending an explicit zero for an optional field differs from leaving that field out, and the Anthropic Go SDK keeps the two cases apart. Writing `anthropic.Int(0)` puts `0` in the request to the Claude API, while never assigning the field keeps it out of the body or query. This works because most optional primitives are declared as `param.Opt[T]` with the `omitzero` tag. Values are assigned with constructors, for example `anthropic.Int(int64)` for integers and `anthropic.String(string)` for text. `anthropic.Point` below is an illustrative type:

```go
Point: anthropic.Point{
	Y: anthropic.Int(1), // optional field will serialize as 1
},
```